**Q: `limits.max_event_read_bytes` defaults to 0 on self-hosted Managed Agents. So that means unlimited, right?**

No. For this setting on a self-hosted Claude Managed Agents server, `0` tells the server to derive the limit from the container's memory limit. A limit still applies.

The setting (environment variable `CMA_LIMITS__MAX_EVENT_READ_BYTES`) is the most bytes of one thread's events that the server will read into memory. When a turn has to read a thread larger than that, the session ends.

To find the number your server actually uses, look for the `event read limit` line in its startup log. The confusion is understandable, because `0` does mean no limit for some other settings, such as `limits.max_streams_per_session`.